**Q: I came across something called Desktop Steward while browsing Claude plugins. What is it, and do I need other software for it?**

Desktop Steward is a plugin in the Claude marketplace that lets Claude work with the files on your own computer. It does this through a separate program, the Desktop Steward app, which runs on that computer. The plugin's listing says it works with the free Desktop Steward app, so the app is the companion piece on your side and it is described as free. On the marketplace page, the plugin comes with an "Add to Claude" link.